**I copied the minimal Python `BashSession` class for Claude's bash tool, and it has `execute_command` and `restart`. Good to ship?**

Not yet, because it has no timeout. That class keeps one bash process alive and reads output until a sentinel, a unique marker line echoed after each command, appears. When a command never completes, for instance one that waits for input, the sentinel never arrives and the session stays blocked forever.

A complete implementation gives every command a deadline. Once a command hangs past it, kill the shell along with every process it started, then restart the session. The example already launches bash with `start_new_session=True`, which gives the shell its own process group so that a timeout can kill every child. Claude only chooses the command, so this timeout is your application's responsibility.